`AnthropicVertex` and `AnthropicGoogleCloud` are the Anthropic Python SDK's two Google Cloud clients, and each serves a different offering. `AnthropicVertex` is for Claude Models on Google Cloud (Google managed) and needs the `vertex` extra. `AnthropicGoogleCloud`, which is in beta, is for Claude Models on Google Cloud (Anthropic managed) and needs the `google_cloud` extra.

```bash
# AnthropicVertex
pip install "anthropic[vertex]"

# AnthropicGoogleCloud
pip install "anthropic[google_cloud]"
```